On her personal Pro account, a mobile developer got used to having Claude find her sessions on other machines and operate the computer from the terminal. After joining a company on the Team plan, she signed in with her work account and neither ability was there.

Two Claude Code features are involved. Remote Control is the connection that a session needs before Claude can find cloud sessions and sessions on other machines. Computer use in the CLI is the other. Both are available on Pro, Max, and Ultra. On Team and Enterprise plans, both are Owner-enabled, so she needs the organization's Owner to enable them.

Remote Control also needs a claude.ai sign-in, and Claude Code turns it off whenever `ANTHROPIC_BASE_URL` points at a host other than `api.anthropic.com`. If it still fails after the Owner acts, that variable is worth checking.